# Security by Architecture in Claude Managed Agents

Anthropic's position on agent security begins with how agents work. An agent running unattended inside a company's code and systems takes steps that no one can be counted on to check one by one, so its limits have to be built into the system itself. For that reason, Anthropic says, agent security starts with architecture.

Claude Managed Agents, Anthropic's set of APIs for building and deploying autonomous agents, was designed around four principles:

1. The brain and the hands are split.
2. Credentials stay out of the sandbox.
3. Network access can be limited.
4. Every session leaves a full record.

All four hold in each hosting arrangement: Anthropic hosting everything, the customer hosting only the sandbox, or the customer hosting the whole service, an option announced in private beta on November 12, 2026.

## The first principle in detail

The "brain" is the harness, the component that calls Claude. The "hands" are the sandbox, the place where the agent's code runs. Managed Agents keeps the two apart by design. Code written by the agent executes inside the sandbox, while three things remain outside it: the agent loop, the session history, and the secrets held in vaults, which are designed to keep credentials out of the sandbox.

The split also changes how a run behaves. An agent does not depend on a single sandbox lasting for its entire run. A sandbox starts only at the moment a tool needs one. Session history is kept as an event log outside the sandbox.